**A successful response to a `speed: "fast"` request proves Claude used fast mode, right?**

Not always. Claude Opus 4.6 is the counterexample: it doesn't support fast mode, Claude's setting for higher output tokens per second, yet a request to it with `speed: "fast"` and the `fast-mode-2026-02-01` beta header goes through without an error. It is simply served at standard speed, and the response's `usage.speed` field says `"standard"`. Read that field instead of inferring the speed from success.

The platform matters too. Send that Claude Opus 4.6 request to Claude Models on Google Cloud (Anthropic managed) and you get a `400` error, which the beta header does not prevent. For actual fast output through the Claude API's Messages API, pick a supported model such as Claude Opus 5.5.